`thinking_delta` events deliver the text of a thinking block in a Claude API stream, and their content depends on the `display` setting.

| `display` | Content of the events |
| --- | --- |
| `"summarized"` | The summary text |
| `"omitted"` | An empty string, in at least one event |
| `"updates"` | Text in progress update blocks, and an empty string in reasoning blocks |
| `"titles"` | One thinking title in each event that has text |

Under `"summarized"`, some models send the text only after the reasoning ends.